A client of Anthropic's minimal Claude Agent SDK chat demo learns that its WebSocket connection is established when the server sends `{ type: "connected" }`, a message with only a type field. The chat history arrives as `{ type: "history", messages: [...] }`. The AI's response comes through as `{ type: "assistant_message", content: string }`. These three server-to-client messages are part of the WebSocket protocol of Simple Chat App, found in the GitHub repository anthropics/claude-agent-sdk-demos.